Claude for Government Desktop is the application through which agencies received Claude Code and Claude Cowork in public beta on July 7, 2026. According to Anthropic, it deploys through standard agency MDM platforms. MDM stands for mobile device management, the class of tools that organizations use to administer their devices.